# Data Profile and Schema Document: Two Layouts in `/explore-data`

The `/explore-data` skill, in the data analyst plugin of Anthropic's knowledge-work-plugins GitHub repository, defines two written layouts. One is the command's output report, and the other is a Markdown template for documenting a dataset for team use.

| | Data profile | Schema documentation |
|---|---|---|
| Purpose | Report the results of profiling | Document a dataset for a team |
| Heading | `Data Profile: [table_name]` | `Table: [schema.table_name]` |
| Opening material | Overview section | Six header fields |
| Column coverage | Column Details, a summary table | Key Columns table |
| Problems | Data Quality Issues, flagged with severity | Known Issues, with gotchas for analysts |
| Last section | Recommended Explorations | Common Query Patterns |

The profile has four sections in all. Its Overview states the row count, the column count broken down by type and the date range. Recommended Explorations is a numbered list of suggested follow-up analyses.

The schema document starts with these fields, where grain means what one row represents:

```markdown
**Description**: [What this table represents]
**Grain**: [One row per...]
**Primary Key**: [column(s)]
**Row Count**: [approximate, with date]
**Update Frequency**: [real-time / hourly / daily / weekly]
**Owner**: [team or person responsible]
```

Four sections follow the header. Key Columns is a table whose headings are Column, Type, Description, Example Values and Notes. Relationships lists joins and parent links, such as a table being the parent of `event_details` (1:many on event_id). Known Issues records data quality issues and gotchas for analysts, and Common Query Patterns lists typical use cases for the table.